When an organization deploys custom spinner tips and a developer adds more in `~/.claude/settings.json`, Claude Code shows tips from both. For the tips file path, the prefix and the switch that hides built-in tips, only one value is used. Claude Code looks at managed settings, the `--settings` flag and user settings, and for each of `tipsFile`, `label` and `excludeDefault` takes the highest-precedence one that sets that field. If only the user file has `"label": "Acme tip"` (v2.1.247 or later), that label is used. These rules govern the `spinnerTipsOverride` key.